granular-scopes.md, the granular OAuth scopes reference in the partner-built Zoom plugin of Anthropic's knowledge-work-plugins repository, shows different suffix patterns for two groups of Zoom endpoints. Each Whiteboard Export, File, Import, Project and Settings endpoint has an unsuffixed scope plus an `:admin` scope, as in `whiteboard:write:export` and `whiteboard:write:export:admin`. The Zoom Account "Accounts" endpoints use only `account:` scopes that end in `:master` or `:admin`, and each of them includes a `:master` scope, such as `account:update:options:master`.